**Lookup card: message thread error codes and what to do with them**

Use this card when Python code sends `thread` directly to the Claude Messages API (beta `message-threads-2026-08-12`). A *create* request starts a thread with the full conversation, a *continue* request adds only new messages, and a *replay* is a create request that replaces a thread which could not be continued.

First extract the code from the `anthropic.APIStatusError`:

```python
def error_code(e: anthropic.APIStatusError) -> object:
    body = e.body if isinstance(e.body, dict) else {}
    return ((body.get("error") or {}).get("details") or {}).get("error_code")
```

Each lookup falls back to an empty dict, so an error without a dict body, without `details` or without a code gives `None` and does not crash the handler.

| Failed request | Code | Action |
|---|---|---|
| continue | `thread_not_found`, last reply not from a replay | replay in a new thread |
| continue | `thread_not_found`, last reply from a replay | stop threading |
| continue | `thread_already_continued` | replay in a new thread |
| continue | `thread_continue_in_flight` | replay in a new thread |
| continue | `thread_unsupported_request` | stop threading |
| continue | any other code, or `None` | re-raise |
| create | `thread_unsupported_request` | stop threading |
| create | any other code, or `None` | re-raise |

"Stop threading" means setting a flag such as `threaded = False` and leaving it that way for the rest of the conversation. The turn that failed goes out again immediately with no `thread` field, and all turns after it do the same.

The two `thread_not_found` rows require a second flag, `replayed`, recording whether the previous reply came from a replay. The create request tolerates a single code, while the continue request handles four; everything outside those sets reaches the caller as an exception.